An operations manager at a wealth firm asks why the software can't simply work out a family's accounts by surname and spare advisors the question. It seems to him like an easy thing to automate.

Anthropic's Claude for Financial Advisors plugin takes the opposite position in its rules for account-only systems, such as custodians, that store accounts and owners without a household record. Which accounts make up a household is the advisor's to say. The reason is that names are an unreliable guide: a joint account, a trust account or an account under a maiden name can all belong to the household without a name match. A read, the request that pulls data from the system, cannot settle this either. So the rules have Claude search by the members' names, show the results, and leave the decision about membership to the advisor.